**Embedded sites in MCP Apps: concepts**

An MCP App gives an MCP server an interactive UI in Claude, and each rendered instance of that UI is called a view. A view can contain an `<iframe>` that loads a website, and that website is an embedded site. A company with its own web editor or dashboard can use this to show the existing product inside the view. The feature assumes a working MCP App in Claude that a remote MCP server serves.

Two parties have to act before the site loads. The developer declares the site's origin in `frameDomains` and sets the `frame-ancestors` header on the site. Claude then has to allow that origin for the connector, so a declaration alone does not load anything.

Whether Claude allows an origin depends on the kind of connector. A directory connector has a listing in the Connectors Directory. A custom connector is one that a user adds to Claude by URL, and for embedded sites it counts as custom only when its address matches no directory listing.

Among directory connectors, the listing type decides the outcome. Under a Verified listing, a site loads only when the listing allows its origin, and an origin that the developer declares later stays blocked until the listing allows it too. Under a Community listing, Claude blocks the origin.

Local servers are blocked as well. One case is easy to confuse with a local server: a server that runs on the developer's own machine but that Claude reaches through a tunnel URL is a custom connector, and it follows the custom connector rules.